The participant tiles in Mei's property-viewing app keep landing in the wrong place. She has been working out where each one belongs by measuring from the corner of the monitor, and the result doesn't match what she drew.

Her app uses Custom UI mode of the Zoom Meeting SDK for Windows, where the SDK draws video into the app's own window. The partner-built Zoom plugin in anthropics/knowledge-work-plugins explains that video element positions are RECTs relative to the video container's client area, not screen coordinates. A video element is not a separate window. It is a logical render region within the container's single Direct3D surface, and `SetPos(RECT)` tells the SDK's compositor where to place it.

Mei should therefore measure from the container. The plugin's example starts at 0, 0 and uses the client area's width and height to fill the top 70%:

```cpp
RECT activeRect = { 0, 0, width, (int)(height * 0.7) };
pActiveElement->SetPos(activeRect);
```